An IT trainer is showing a class how an AI agent drives a Mac inside a virtual machine, and a student asks what the differently colored lines scrolling past in the terminal mean.

In the computer-use-best-practices quickstart from Anthropic's claude-quickstarts repository, the model's response streams to the terminal live, and each kind of output has its own look. Thinking appears in dim gray, and assistant text appears in normal weight. Every tool call is a cyan line with a right arrow:

```
→ computer({"action": "screenshot"})
```

The loop then carries out the requested tool against the real machine, which can mean taking a screenshot, moving the mouse, typing or launching an app. The outcome prints as a yellow line with a left arrow:

```
← computer: [image 105KB]
```

Cyan therefore marks what the model asked for, and yellow marks what the machine returned.